Claude Sonnet 5 is described on Anthropic's page for the webinar "Production-Grade Agents on Claude Sonnet 5: Live with Zed and ClickHouse" as bringing "top-tier intelligence to long-running, high-volume agent work". The same page makes a claim about cost: it says the model's price-to-performance ratio lets a team run Sonnet 5 across an entire product rather than reserving it for the hardest calls.